A deal lead notices that one customer agreement reads as freely assignable to successors, yet the purchase agreement names it among the consents that must be obtained after closing. She asks which signal should decide its priority.

In the integration-management skill of Anthropic's claude-for-legal corporate-legal plugin, the purchase agreement decides. Any contract flagged in the agreement's Required Consents schedule is overridden to Tier 1, whatever assignment mechanism Claude classified it under. Her contract goes to Tier 1 even though its clause alone would suggest `auto-assign`.

Tier 1 is the group for Required Consents: these contracts are named in the schedule, carry a hard deadline, and consent must be obtained. In each Tier 1 tracker entry, the `pa_deadline` field is populated from the Required Consents schedule.